**Q: In my vimrc, `jj` escapes insert mode. Can Claude Code's vim mode do that, and can I add three-key or other mappings too?**

The `jj` mapping works through Claude Code's `vimInsertModeRemaps` setting, which maps a two-key INSERT-mode sequence to Escape and so returns you to NORMAL mode. This `~/.claude/settings.json` enables vim mode and adds the mapping:

```json
{
  "editorMode": "vim",
  "vimInsertModeRemaps": { "jj": "<Esc>" }
}
```

General remapping is not on offer. Every key in the object must be exactly two printable characters typed in sequence, which rules out three-key sequences. The only supported target is `"<Esc>"`. Don't put the entry in a project's `.claude/settings.json` or `.claude/settings.local.json`, because Claude Code ignores it there.